**Questions and answers: Update Slack Channel for Claude Tag**

*Which Claude API call changes what a Slack channel stores for Claude Tag?*
Use Update Slack Channel, a beta endpoint. It is a POST to `/v1/organizations/claude_tag/slack_channels/{id}`, where `id` is the channel's identifier starting with `slch_`.

*Do I have to send every setting each time?*
No. Anything you omit stays as it is. To make a channel inherit a setting, send that setting as null, which clears the stored value.

*If one value is rejected, are the others saved?*
They are not. One refused value means that no setting in the request is stored.

*Which status goes with `claude_tag_writes_not_enabled`?*
That code arrives with HTTP 403. The codes `api_key_scope_missing`, `organization_level_scoped_api_key_required` and `compliance_configuration_restricted` use 403 too.

*What status accompanies `slack_channel_set_up_settings_conflict`?*
It comes with HTTP 409, and it is the only code specific to this endpoint that uses that status.

*Which codes concern an environment that is not found?*
Both `environment_not_found` and `slack_channel_set_up_environment_not_found` are returned with HTTP 404.

*Where do I read these codes?*
Each one is the value of `error.details.error_code` in the response body. A client should also be ready for the general HTTP errors that any Claude API method can return.